An HR analyst at a consultancy wants a table showing who joined the firm's Anthropic organization, when they joined and what role each person holds. A developer colleague has to decide which columns are possible.

Each member returned by the Claude API's beta List Users endpoint, `GET /v1/organizations/users`, is a `BetaOrganizationUser` object:

```json
{
  "id": "user_01WxYzAbCdEfGhJkMnPqRsTu",
  "added_at": "2024-10-30T23:58:27.427722Z",
  "email": "user@example.com",
  "name": "Jane Doe",
  "role": "admin",
  "type": "user"
}
```

The join date column comes from `added_at`, an RFC 3339 datetime string that marks when the user joined the organization. `name` and `email` identify the person, `role` is the organization role and `id` is the user's ID. The `type` field is always `"user"`, so it adds nothing to the analyst's table.